A tag request can succeed and still miss the work it was meant for. This happens when a classic claude.ai project has been upgraded to the new projects experience and the request to the beta project tag endpoints carries the old ID. The classic ID is still accepted, but the tag lands only on the archived classic project. Since new work happens in the project that the upgrade created, the request should carry the upgraded project's ID.